**Total beginner with benchmarks. Anthropic's Claude coding numbers seem to have different denominators. How many SWE-bench Pro problems are there?**

Anthropic's measurements use three counts, each narrower than the last:

1. **482:** the subset of SWE-bench Pro selected for compatibility with Anthropic's evaluation harness.
2. **478:** what remains in a version whose grading containers reach only internal package mirrors. One problem is dropped because its test needs a live website, and the reference solution fails on three more. Claude Opus 5.5 and Claude Sonnet 5.5 figures use this count.
3. **463:** the 478 minus 15 problems whose reference solution fails without network access. Comparisons involving Claude Fable 5.2 use this count.

Check which count a percentage uses before you set it beside another.